Reaching Claude through a cloud platform changes where you begin when you want Anthropic to distinguish your customers' traffic. There is separate setup guidance for that case, and it is the place to start. It also adds an early question for anyone intending to offer end customers zero data retention (ZDR), namely whether offering it is possible, which goes to your account team before anything else. The feature you are setting up on the cloud platform is user profiles.